**Exercise with solution: identify the MCP working group from its leads**

Each clue describes one active working group of the Model Context Protocol (MCP). Kurtis Van Gent and David Soria Parra each lead more than one group, so a single name is not enough to settle the answer. For every clue, give the group, its focus, and its Discord channel.

**Clues**

A. Kurtis Van Gent and David Soria Parra lead it together.
B. Kurtis Van Gent leads it with Shaun Smith.
C. David Soria Parra leads it with Sam Morrow Drums.
D. David Soria Parra leads it with Den Delimarsky and Sambhav Kothari.

**Solution**

A is Core Primitives. It falls under the roadmap's Improved Primitives area, where it handles the shape, stability, and audience of tool results. Its channel is `#core-primitives-wg`.

B is Transports. This group evolves the transport bindings of MCP and the transport-adjacent protocol architecture, and it uses `#transports-wg`.

C is Server Card. A standardized Server Card document, used for discovering MCP servers, is its focus, and its channel is `#server-card-wg`.

D is Infrastructure, the one answer with no channel to give, because none is listed for it yet. It works on shared project infrastructure and on automation that makes routine administration self-service.

**Tally**

Van Gent is a lead of two groups, Core Primitives and Transports. Soria Parra is a lead of three, namely Core Primitives, Server Card, and Infrastructure. Core Primitives is the only group that has both of them as leads.